A Go microservice that explains sensor alerts for a greenhouse operator already runs with AWS credentials. Its author wants Claude calls to reuse them with no key-handling code.

Anthropic's Go SDK has a `bedrock` package for Amazon Bedrock. Passing `bedrock.WithLoadDefaultConfig` to `anthropic.NewClient` makes the client use the default AWS credential provider chain. Requests go through `client.Messages.New` with `anthropic.MessageNewParams`:

```go
import (
	"context"
	"fmt"

	"github.com/anthropics/anthropic-sdk-go"
	"github.com/anthropics/anthropic-sdk-go/bedrock"
)
// ...
	client := anthropic.NewClient(
		bedrock.WithLoadDefaultConfig(context.Background()),
	)

	message, err := client.Messages.New(context.Background(), anthropic.MessageNewParams{
		Model:     "global.anthropic.claude-opus-4-6-v1",
		MaxTokens: 256,
		Messages: []anthropic.MessageParam{
			anthropic.NewUserMessage(anthropic.NewTextBlock("Hello, world")),
		},
	})
	if err != nil {
		panic(err)
	}
	fmt.Println(message.Content)
```

The model here is Claude Opus 4.6. On Bedrock it doesn't support API version `2026-10-21`, the latest SDK's default, so the service should pin an earlier SDK version.